**Preparing for a Claude renewal with per-team numbers**

A single blended usage figure says little about what each team gets from Claude. For a renewal or budget discussion, an organization can instead present adoption, cost, and output team by team, along with the types of work done and the list-price cost of each. The Claude Enterprise feature that produces this view is smart reports. Its purpose is understanding adoption and planning investment, so it should be kept out of individual performance reviews and employment decisions.